**Q: I came across mcp-server-fhir in Anthropic's healthcare repo. What is it, and will it talk to our hospital's Epic system?**

mcp-server-fhir, in the anthropics/healthcare GitHub repository, is a local MCP (Model Context Protocol) server that communicates over stdio and gives an agent access to clinical data. It works against any SMART-on-FHIR R4 endpoint, including Epic, Oracle Health (Cerner), MEDITECH, athenahealth, OpenEMR, HAPI and other conformant servers. It uses the SMART client_id that your organization has registered with its electronic health record (EHR) system.

Epic is therefore supported, but note the status. The server is experimental and pre-release, intended for evaluation against test or sandbox FHIR servers. It is not validated for clinical use, and its write tools should not be pointed at a production EHR.